**Q: Two problems with the Zoom Meeting SDK in the browser: a SharedArrayBuffer error, and a component that won't render. Causes?**

The troubleshooting guide in the partner-built Zoom plugin for Claude lists both among its web-specific Meeting SDK issues, and it gives them different possible causes. For the SharedArrayBuffer error, the possible cause is missing headers, and the solution is to add COOP/COEP headers. For a component that doesn't render, the possible cause is that the wrong container is being used, so check the `zoomAppRoot` element. The first fix concerns headers and the second concerns your page's container element, so work through them separately.